To tell which parts of the Anthropic C# SDK (anthropics/anthropic-sdk-csharp) belong to the beta side of the Claude API, a developer can read the names. Services reached through `client.Beta.*` are beta, and so are the model namespaces under `Anthropic.Models.Beta.*`. Public helpers built over types that exist only in beta follow suit and are named `Beta*`. This naming reflects the API's own split, and the marker throughout is the `Beta` prefix.